**Do the models retired in July 2025 share one replacement?**

*I'm building a lookup table that rewrites old Claude model IDs. Claude 2, Claude 2.1 and Claude Sonnet 3 went out as a group, so one target for all three?*

Use two targets. The three models did share their dates: Anthropic deprecated them on January 21, 2025 and retired them on July 21, 2025. Their recommended replacements differ, though. Claude 2 and Claude 2.1 both map to `claude-opus-4-8`, while Claude Sonnet 3 maps to `claude-sonnet-5-5`. As a plain Python dictionary:

```python
REPLACEMENTS = {
    "claude-2.0": "claude-opus-4-8",
    "claude-2.1": "claude-opus-4-8",
    "claude-3-sonnet-20240229": "claude-sonnet-5-5",
}
```

Requests that still name any of the three old IDs fail, because the models are retired.